Searching for screenshots in past sessions, a QA developer at a smart-thermostat maker finds the string `[image content not shown]` in laptop transcripts and no trace of an image block in cloud transcripts. Both sets came from the Compliance API session endpoints on Claude Enterprise.

The two families treat non-text content differently. A local transcript, from a user's machine, replaces each image, PDF, or other binary or structured block with a placeholder `text` block like that one, with `truncated` set to `true`. A remote transcript, from the cloud, omits non-text blocks. Raw file bytes are never returned by either.

Counting placeholders therefore works for local sessions only. To learn which files were involved, the developer reads tool-call inputs and outputs, where file names appear in both families. Generated artifact content, such as a bug summary that Claude produced, appears inside tool-call inputs in both families as well.